**I'm comparing plugins and want the actual names of the skills in MakeBox's Horoshop plugin. Which ones are listed?**

The Claude marketplace listing for Store Manager for Horoshop by MakeBox includes these skills for working with a Horoshop (Хорошоп) store:

- `check-catalog` audits the catalog without changing it.
- `check-payments` compares payments with unpaid orders.
- `connect-horoshop` checks that the plugin is active and the store is connected.
- `control-stock` finds products that are running out, sold out or not selling.
- `import-price-list` compares a supplier price list, spreadsheet or pasted table with the catalog.
- `manage-catalog` finds and edits products and categories.

The listing says that the seller approves every change the plugin makes.